Nothing about a public Slack channel limits who can invite Claude to it: every member may do so. An organization that wants a say over each channel can't rely on invitations. Instead it enables Claude individually in the channels that it approves and then makes off the default for the rest. Reversing that order would cut Claude off in channels where people are working with it. Claude Tag, the feature that puts Claude in Slack, supports this arrangement through the Claude Tag API, which is in beta and restricted to Claude Enterprise organizations.